**My Windows PC can't run the Claude Science virtual machine. Am I stuck with the cloud?**

Not necessarily. With Claude desktop app version 19.39161 or later, the chat offers to run code directly on the PC when the virtual machine can't run. Select **Turn on** to accept.

Running directly also requires Windows 11 24H2 or later with the November 2026 update. Arm PCs need the app's Arm version, and Windows 11 26H1 isn't supported on them yet. An Owner must allow it on Team and Enterprise plans.

The virtual machine is what separates code from your other software and files, so without it your files are less protected. Malicious code could reach them, and code can permanently delete files in folders you add. Conda packages and Claude Science's built-in R don't work in this mode yet.